**The "bound to a different conversation" 400 in production**

The Claude API returns "The block is bound to a different conversation" as a 400 error when a thinking block fails the prefix check, meaning content before it changed. This applies to preserved-thinking models such as `claude-sonnet-5-5`. A production service should log every occurrence and handle it in code so that the conversation carries on. If you instead leave the beta setting `thinking.block_binding.prefix_mismatch_behavior` unset, failing thinking can reach Claude, and you need to watch production traffic to find it.